**400 error after keeping turns past a compaction**

*I paused after compaction, put the last assistant turn back with its thinking intact, and got a 400. I thought thinking blocks should always be passed back?*

This situation is an exception. With the Claude API's threshold compaction (beta, header `compact-2026-01-12`), a summary in a `compaction` block takes the place of the older conversation. The thinking blocks in the turn you kept were generated while that full history was still there. On models with preserved thinking, such blocks fail the prefix check once the summary stands in for the history, and a failed check can produce a 400 error. Strip `thinking` and `redacted_thinking` blocks from the reinserted assistant turn before the next request, and drop the turn if it ends up empty.